# Questions about approving requests with a Claude Code PermissionRequest hook

A `PermissionRequest` hook runs when Claude Code is about to ask for tool permission and can reply with a `decision` object. These answers cover an `"allow"` decision, including the permission update entries it can list in `updatedPermissions`.

**Can the hook change a single parameter of the call?**
It can through `updatedInput`, which is valid only with `"allow"`. The value replaces the entire input, so unchanged fields have to be repeated. Deny and ask rules are then evaluated again on the new input.

**Is `updatedInput` ever required?**
Yes, approving `AskUserQuestion` or `ExitPlanMode` needs it.

**How are working directories changed?**
An `addDirectories` or `removeDirectories` entry does it, with `directories` as an array of path strings and a `destination`:

```json
{ "type": "removeDirectories", "directories": ["/path/to/old-lib"], "destination": "session" }
```

**Which modes can a `setMode` entry select?**
Its `mode` can be `default`, `auto`, `acceptEdits`, `dontAsk`, `bypassPermissions`, `plan`, or `manual` (an alias for `default`), and it also takes `destination`. In Claude Desktop v5.1231.0 or later, the entry is ignored in local sessions and in SSH sessions to macOS or Linux, where the user selects a mode that Desktop lists after the approval.

**Can the hook turn on `bypassPermissions`?**
It can only when the session started with bypass mode available: `--dangerously-skip-permissions`, `--permission-mode bypassPermissions`, `--allow-dangerously-skip-permissions`, or `permissions.defaultMode: "bypassPermissions"` in user, `--settings` or managed settings. Otherwise nothing happens, and the same holds when `permissions.disableBypassPermissionsMode` disables the mode or the session starts in restricted mode. No `destination` causes it to be saved as `defaultMode`.